**Q: Is "5 minutes" a soft limit on the Claude API prompt cache? My follow-up calls land about 8 minutes after the first one, and I'm hoping for some grace.**

At 8 minutes, with nothing refreshing the entry in between, expect a miss. Anthropic tested this on October 20, 2026, with a 10,000-token system prompt on the 5-minute cache, three times each on Claude Fable 5.1, Claude Opus 5.5, Claude Sonnet 5.5, and Claude Haiku 5.5. In all 12 trials, the request sent 8 minutes after the cache write read nothing from the cache and wrote the prefix (the cached opening part of the prompt) again.

To bridge that gap, consider the 1-hour cache duration or a refresh request. In the same test, a `max_tokens: 0` request at 4 minutes kept the entry readable at 8.